For the team wiki, a developer at a gardening-advice app is building a side-by-side table of what differs between a normal Claude Opus 5.5 call and one with `speed: "fast"`. Output rate and price are filled in. The row for data handling is still blank.

That row reads the same in both columns. Fast mode goes through the same Messages API endpoint and only runs inference faster, so zero data retention (ZDR) applies regardless of the speed setting. Fast mode is ZDR-eligible, with one qualifier for the footnote: restrictions apply to Covered Models.

The rows that do differ are these: fast mode offers up to 2.5x higher output tokens per second, it costs premium pricing, and it has a dedicated rate limit separate from the standard ones.